SKILL.md is the one required file in every Agent Skill, Anthropic's folder format for packaging domain expertise for agents. The file has two parts. It opens with YAML frontmatter containing two required fields, `name` and `description`, and continues with Markdown instructions that the agent follows. A minimal frontmatter block looks like this:

```
---
name: brand-style-guidelines
description: Anthropic's official brand colors and typography…
---
```